**Q: So if my shell exports `CLAUDE_CODE_OAUTH_TOKEN` and my saved Claude Code login is for a different organization, `/background` just says no?**

That's right, as of Claude Code 2.1.337. The release changed both the ← key and the `/background` command to refuse a session in that situation. Two conditions have to hold together: the session uses `CLAUDE_CODE_OAUTH_TOKEN` taken from your shell, and your saved login belongs to another organization.

Pressing ← is therefore no way around a refused `/background`, since the change covers both. If you hit this refusal, compare the organization behind the token in your shell with the organization of the login you have saved.